A hotel-booking startup shows a live count of its engineers' Claude sessions on an office screen. Occasionally the number turns into a red error banner, then recovers when somebody refreshes the page.

The response behind the banner is a 503 `overloaded_error` from the Claude Compliance API's local session endpoints, which serve sessions that run on users' machines:

```text
The local-sessions index is temporarily unavailable. Try again shortly.
```

It means that session listings are unavailable for a brief time, because of load or a backend condition. The condition is transient, which explains why a manual refresh works.

The screen's backend can automate the recovery by retrying with exponential backoff, starting at 1 second and doubling up to 60 seconds. It should leave its `page` cursor where it was, because the failed call returned no data. If the error recurs across runs, contact your Anthropic representative with the `request-id` response header.